**Q: I just started using Claude Code inside VS Code and keep dropping to the terminal to manage things. What did version 2.1.70 add on the editor side?**

Claude Code 2.1.70 added three VS Code features. The first was a spark icon in the VS Code activity bar that lists all Claude Code sessions, with sessions opening as full editors. The second was a full markdown document view for plans, which supports adding comments to give feedback. The third was a native dialog for managing MCP servers. Typing this in the chat panel opens it:

```
/mcp
```

From that dialog you can enable or disable servers, reconnect them and manage OAuth authentication without switching to the terminal.